**Q: I'm reading our Claude Compliance API activity feed and found `claude_code_approvals_org_settings_updated` with `enabled: false`. If a team merges a policy file into their repo next week, does Claude Approvals come back on for them?**

No. In the feed returned by `GET /v1/compliance/activities`, this activity always carries the boolean `enabled`, and false means Claude Approvals is blocked for the whole Claude organization. A policy file merged afterward doesn't turn it on.

A value of true means the organization allows Claude Approvals, which is not the same as running everywhere. It can run in repositories that have a policy file, unless it has been turned off for that repository or for the repository's GitHub organization.